The Nonprofit Workflow Improvement Assessment is the artifact that Claude created in the example for Claude Academy's workflow improvement planner, a Claude.ai use case. It is a multi-step form for documenting a workflow improvement opportunity. Its 10 sections are identification, current state, challenges, inputs/outputs, constraints, technical details, decision points, metrics, additional context, and review.